After a report is delivered interactively, an owner using Anthropic's Small Business plugin may see up to three follow-up suggestions beneath a one-line recap. A cash question leads to "cash forecast" (`cash-flow-snapshot`), overdue accounts receivable leads to "who owes me money" (`invoice-chase`), and a wish to track different things leads to "build me a report" (`report-builder`). Anything the owner turned down earlier in the session stays off the list, and scheduled runs carry no suggestions. This closing is defined in the `report-pack` skill.